**Q: More control sounds strictly better, so why wouldn't everyone self-host their Claude Managed Agents sandbox?**

Because the control has two costs. First, you become the operator of the worker hosts, the machines where your worker program runs the agent's tool calls. That means hardening the sandbox image, controlling network egress, storing and rotating the environment key, and keeping sessions isolated from one another. Second, four cloud environment features go away: `file` and `github_repository` session resources, repository skill discovery, environment variable credentials in vaults, and the preinstalled runtimes and packages. A cloud environment, the default in Claude Managed Agents (beta), leaves you nothing to host. Self-hosting is the right choice only when tools must run on infrastructure you control.